**Worked example: the life of a two-store session, from creation to cleanup**

A developer tests a shopping assistant on Claude Managed Agents with the Anthropic Python SDK. The test involves memory stores, persistent file collections that are still in public beta. An `agent`, an `environment` and a customer `store` exist, and `memory_resource` is the read-write `memory_store` entry for that customer.

First comes a second store, for product notes. `client.beta.memory_stores.create` receives a `name` and a `description`. The session then lists one entry per store, which works for up to eight stores.

```python
catalog = client.beta.memory_stores.create(
    name="Product Catalog Notes",
    description="Current promotions, sizing guidance, and stock notes.",
)
session = client.beta.sessions.create(
    agent={"type": "agent", "id": agent.id, "version": agent.version},
    environment_id=environment.id,
    resources=[
        memory_resource,
        {
            "type": "memory_store",
            "memory_store_id": catalog.id,
            "access": "read_only",
            "instructions": "Brand-wide product guidance. Consult before recommending items.",
        },
    ],
)
```

During the test, anything written to a store becomes an immutable version tagged with the session that made the write. That record lets the developer audit what happened in the customer's store.

Cleanup follows the order used in the Claude Cookbook memory guide of April 24, 2026. Each session must be idle first, which that guide ensured with `wait_for_idle_status`, a helper from its `utilities` module.

```python
wait_for_idle_status(client, session.id)
client.beta.sessions.archive(session.id)
client.beta.memory_stores.delete(store.id)
client.beta.memory_stores.delete(catalog.id)
client.beta.agents.archive(agent.id)
client.beta.environments.archive(environment.id)
```

Both stores, the shared catalog included, go through `delete`. The session, the agent and the environment go through `archive`.